A customer's automated phone call went badly overnight, and the solutions engineer handling the account has to find out why before a prospect meeting. On Vapi, the Claude-powered assistant Composer can read call transcripts, diagnose why a call went wrong, and suggest or apply a fix directly. The Claude customer case study on Vapi reported that this compressed hours of debugging into minutes. It also reported that Vapi's solutions engineers stood up customer-specific demo agents in real time during prospect calls. In one case, a customer flagged a configuration option that was exposed in Vapi's API but had no UI surface yet. A team member asked Composer to make the change, and Composer updated the configuration through the underlying API without anyone waiting for a UI to ship.